The Messages API MCP connector, the Claude Managed Agents MCP connector and the custom connector in claude.ai are the three direct routes from Claude to a Model Context Protocol (MCP) server. All three are for a server that is already reachable from the internet, and none involves a tunnel. A private server is a separate case, handled by MCP tunnels, which Claude Enterprise has available and Claude Platform offers in research preview.